**Worked example: pricing Fast Mode on Claude Opus 5.5 through Google Cloud**

Fast Mode on Claude Opus 5.5 is generally available to customers of Claude Models on Google Cloud (Anthropic managed), the Anthropic-operated way to use Claude on Google Cloud. Anthropic describes it as a mode that prioritizes speed, with up to 2.5x faster output token generation. The 2.5x figure is an upper bound. Anthropic intends the mode for rapid iteration, live debugging, and interactive agents where output speed results in a better user experience.

**Prices.** Input tokens cost $8 per million and output tokens cost $40 per million.

**Scenario.** Suppose a team uses Fast Mode on Claude Opus 5.5 for live debugging and, over some period, sends 2 million input tokens and receives 0.5 million output tokens.

| Token type | Volume | Rate per million | Cost |
|---|---|---|---|
| Input | 2 million | $8 | $16 |
| Output | 0.5 million | $40 | $20 |
| Total | | | $36 |

Output makes up a fifth of the tokens here but more than half of the cost, because each output token is priced at five times an input token.

**Where the charge goes.** The $36 is billed through the team's single Google Cloud invoice, and the usage draws down the Google Cloud commitment that the team already has.

**If the team has an existing discount.** The total above uses the listed rates. Anthropic's advice to customers with a discount is to contact their Anthropic or Google Cloud account executive before starting with the Anthropic managed offering, so that the discount is applied correctly. Usage that has already happened cannot be discounted retroactively.